Sizing a job means knowing two numbers: how much context the model handles and how much text a request can return. The first is 1M tokens, the default context window. The second is a ceiling of 128k output tokens, applied to each request separately. Both numbers hold for Claude Fable 5.2 (`claude-fable-5-2`) and equally for Claude Mythos 5.2 (`claude-mythos-5-2`).